`Handler.Create()` and `AddSource` serve two separate observability needs in the Anthropic C# SDK. The SDK has no logging option, so `Handler.Create()` is used to write a middleware that logs requests, and that middleware is set in `Handlers` when the client is created. Tracing works through OpenTelemetry: after the application adds the SDK's sources to its tracer provider with `AddSource("com.anthropic.sdk.csharp*")`, the SDK emits a span for each request that it sends to the Claude API.